A backend developer reading the online guide for calling Claude from Go notices a paragraph that seems unclear and wants to get it improved. She has the anthropics/anthropic-sdk-go repository cloned and wonders where a documentation fix should go.

The repository's CONTRIBUTING.md answers this directly. The documentation for the Anthropic SDK for Go, the library that gives Go applications access to the Claude API, lives at platform.claude.com/docs/en/api/sdks/go. The stated way to suggest a change to it is to open an issue. So she opens an issue that describes the unclear paragraph and the wording she would prefer.